A Claude Code stream that goes quiet after its response headers have arrived is not governed by the first-byte deadline. The byte-level watchdog begins running at that moment, and the stalled-stream rules decide the outcome. Before the headers arrive, both the first attempt and the retry are bounded by the request timeout minus one second whenever that timeout is positive, and a positive timeout below 11 seconds disables the first-byte deadline. The variable that sets this request timeout is `API_TIMEOUT_MS`.